**`egress.clusterCIDRs` and `egress.clusterIsPrivate`**

`egress.clusterCIDRs` is a value of the `cma-sandboxes` Helm chart (anthropics/anthropic-cli) that cannot normally be left empty: while it is empty, the chart refuses to install. The one exception is when `egress.clusterIsPrivate` is true, in which case an empty `egress.clusterCIDRs` is accepted. The check exists so that the API endpoint is never left reachable by omission.